Everything at a car-auction analytics firm goes through Microsoft Foundry, yet the sample a developer found for letting Claude browse dealer listings begins with `client = Anthropic()`, which calls the Claude API. He wonders whether the agent has to live outside the company's usual setup.

It can stay on Foundry. The browser and computer toolsets in Anthropic's Python and TypeScript SDKs are in beta on each of these platforms:

- Claude API
- Amazon Bedrock
- Claude Platform on AWS
- Claude Models on Google Cloud (Anthropic managed)
- Claude Models on Google Cloud (Google managed)
- Microsoft Foundry

To run on a supported platform other than the Claude API, create that platform's SDK client in place of the Claude API client. Each platform's page shows its client. He still supplies a driver, the component that operates the browser or desktop, and passes it in `tools`.